A novelist has spent months discussing her fantasy series with Claude in chat. Now she wants Claude to outline an unrelated cookbook as a multi-step job, starting fresh, without her fictional world shaping the result or the cookbook coming up in later chats.

Claude Cowork sessions in the cloud share memory with chat. Claude begins a Cowork task from what it already remembers from her chats, and what comes up during the task carries back to chat. That helps with the series, but not here.

To run this single task without memory, she opens the "+" menu and turns "Memory" off before sending the first message. Timing matters: the setting is fixed when the task starts and can't be changed later. Cowork is available on paid plans (Pro, Max, Ultra, Team and Enterprise).